Async tools, which let a Claude Managed Agents agent work on while tool calls are open, suit new sessions and new deployments. They are better left off when the client already exists, because they alter how a client has to answer tool calls. Amazon Bedrock is another case for leaving them off, and so is any model that doesn't support them.